A rejected parameter, a rejected header and an organization without the Compliance API enabled share one outcome. In each case the request's syntax was valid, something has to change before it is sent again, and the error message says what. That change is a correction to the request or, for the third cause, enabling the Compliance API. All of them come back as 400 Bad Request, so an automatic retry loop should leave that status out. Two 400s with their own `error.details.error_code`, `transcript_page_read_limit_exceeded` and `api_key_not_restricted_to_organization`, need separate handling.